**Q: Filtering `anthropic_beta_memory_stores` by creation time in Terraform: a store created exactly on the boundary is kept, correct?**

Correct, both bounds are inclusive. The `anthropic_beta_memory_stores` data source in the Anthropic Terraform provider (public beta) has two optional String arguments for creation time. `created_at_gte` is the lower bound and returns only memory stores created at or after the time you give. `created_at_lte` is the upper bound and returns only memory stores created at or before the time you give. A store whose creation time equals either bound passes that filter. In the results, each object in the read-only `items` list shows when its store was created in the `created_at` attribute.